To line up a file upload or sign-in in Claude with entries already stored in a SIEM, a security team matches on user ID, email address, IP address, user agent, and timestamp. The Compliance API exposes these on its `Activity` records as `actor.user_id`, `actor.email_address`, `actor.ip_address`, `actor.user_agent`, and `created_at`. Those records come from the Activity Feed, which logs events such as authentication and file uploads.